During a design review, a security analyst named Fatima asks whether a short list of permitted domains guarantees that an agent's shell commands can reach nothing else. The agent is built with the Python Agent SDK and lists those domains in `allowedDomains`, part of the sandbox's `network` configuration.

The list is not a guarantee. The built-in Claude Code sandbox proxy enforces the network allowlist based on the hostname that a process requests. By default it doesn't terminate or inspect TLS traffic, so techniques such as domain fronting can potentially bypass the allowlist.

Fatima should record this as a known limitation of the default setup. If the team needs more than a hostname check, a TLS-terminating proxy can be configured, and the secure deployment guidance describes how to do it.